**How do I download our current Claude Desktop configuration to a file without clobbering my last good copy if the request fails?**

Send a GET request to the Admin API's `desktop_config` endpoint, write the output to a temporary file, and rename it only on success. With an Admin API key that has the `read:desktop_config` scope stored in `ANTHROPIC_ADMIN_KEY`, run:

```bash
curl -sS --fail-with-body https://api.anthropic.com/v1/organizations/desktop_config \
  -H "x-api-key: $ANTHROPIC_ADMIN_KEY" \
  -H "anthropic-version: 2023-06-01" \
  -o desktop-config.json.tmp \
  && mv desktop-config.json.tmp desktop-config.json
```

If the request fails, `mv` never runs, so your saved `desktop-config.json` stays as it was and the error message is in `desktop-config.json.tmp`. The `--fail-with-body` flag needs curl 7.76 or later. A read returns `404` when no configuration has been saved yet.